**Q: Claude Platform on AWS calls the Anthropic API, so Claude Code Channels should work there just like with a Console key, yes?**

They don't. Channels work with only two authentication methods: a Claude subscription, where you sign in with a claude.ai account, and the Anthropic Console, where you use an Anthropic API key or sign in to a Console account.

Channels are unavailable on the other five Claude Code providers:

- Amazon Bedrock
- Claude Platform on AWS
- Google Cloud (Anthropic managed)
- Google Cloud (Google managed)
- Microsoft Foundry

Reaching an Anthropic-operated service through a cloud provider doesn't qualify. Google Cloud (Anthropic managed) and Microsoft Foundry are both Anthropic-operated, and neither supports Channels.